**Zoom Video SDK for Web, late join: loop over `getAllUser()` and attach video for every entry, right?**

Not every entry. The mid-session join pattern in the partner-built Zoom plugin (in Anthropic's knowledge-work-plugins repository) skips two groups: users whose camera is off, and the current user. After joining, the app reads all participants with `client.getAllUser()` and its own ID with `client.getCurrentUserInfo().userId`, then filters on the `bVideoOn` flag and the ID:

```javascript
const users = client.getAllUser();
const currentUserId = client.getCurrentUserInfo().userId;

for (const user of users) {
  if (user.bVideoOn && user.userId !== currentUserId) {
    const element = await stream.attachVideo(user.userId, VideoQuality.Video_360P);
    container.appendChild(element);
  }
}
```

Here `client` is the SDK's `VideoClient`, `stream` is the media stream obtained from `client.getMediaStream()` after joining, and `container` is the page element that holds the videos.